`textBlock.text()` gives the words of one text block in a Claude API response, and it is the last call in the Anthropic Java SDK's basic printing pattern. A `Message` stores its output as content blocks, the separate pieces available from `response.content()`. Before `textBlock.text()` can be called, the stream of those blocks passes through `.flatMap(block -> block.text().stream())`, which leaves the text blocks.

```java
Message response = client.messages().create(params);
response.content().stream()
    .flatMap(block -> block.text().stream())
    .forEach(textBlock -> System.out.println(textBlock.text()));
```